**Q: Checking my setup: Claude Code installs globally through npm, then I just run one command inside my repo?**

That matches the steps in Anthropic's article "How to integrate APIs seamlessly," published October 27, 2025. Claude Code, Anthropic's agentic terminal tool, is installed with:

```
npm install -g @anthropic-ai/claude-code
```

You then launch it from within your project:

```
claude
```

From there you can start describing API integration work. The article introduces these commands in its discussion of complex integrations, those that span multiple services or need comprehensive error handling across a codebase, which is where Anthropic suggests scaling up from the Claude.ai web interface to Claude Code.